**Q: So I ran my Claude Code plugin's evals twice without touching anything, and the rubric check passed once and failed once. Is something broken?**

Probably not. An `llm` grader in `claude plugin eval` asks a judge model for a verdict against your rubric, so its answer can differ between runs. The variation grows with the length of the text the judge has to read. Two habits keep the score steady enough to trust. First, keep `llm` graders for short outputs, and check long ones such as generated files with a `regex` grader. Second, write the rubric as concrete PASS and FAIL conditions:

```markdown
---
type: llm
---

PASS if <what a correct response contains>.
FAIL if <what a wrong or missing response looks like>.
```

Replace the placeholders with specific conditions for your case.